The founder of a tutoring startup has only a loose idea for an agent and dreads being handed a long questionnaire before he has said what he actually wants.

The first step of launch-your-agent, Anthropic's Claude Code skill for building on Claude Managed Agents, starts lightly. It tells Claude to open with a warm welcome, 2–3 examples and an open question, and then to let the founder explain before steering. The interview that follows is iterative, and boundaries (what the agent must never do) are raised only in context.

Once the design has taken shape, Claude reads it back as a brief in three parts: a table of the primitives (the building blocks being configured, such as agent, tools and memory), a v1/v2 section for later versions, and an eval table of test cases. The founder approves the brief via AskUserQuestion.